Missing Excel add-in or Claude Science sessions in the Compliance API's local results, with Cowork and Claude Code sessions still present, can trace back to an organization-level condition. Under it, the endpoints for sessions on users' machines return those two products and no others, and the storage period for captured session content is 30 days. That behavior applies to Claude Enterprise organizations in which HIPAA readiness is enabled.